**My Windows app joins the Zoom Video SDK session fine, but none of my raw audio handlers ever fire. What did I miss?**

The Zoom plugin's raw audio capture guide, in Anthropic's knowledge-work-plugins repository, attributes missing audio callbacks to audio not being connected. Its fix is to start audio inside `onSessionJoin()`, the delegate callback for joining the session:

```cpp
void onSessionJoin() override {
    sdk->getAudioHelper()->startAudio();
}
```

Add this override to the `IZoomVideoSDKDelegate` class that holds your raw audio handlers, such as `onMixedAudioRawDataReceived`. The call gets the audio helper from the `sdk` object and then calls `startAudio()` on it to connect audio.